On the Claude API, the `thinking` and `effort` settings are rendered into the prompt itself. Prompt caching is a prefix match on the exact bytes of that rendered prompt, so these settings influence which cache entry a request writes or reads. This matters for a pre-warm, a `max_tokens: 0` request sent to write the cache before real traffic arrives. If the pre-warm carries thinking or effort values that differ from those of the real requests, it can write an entry that the real requests never hit.